**Can I tidy up the request before retrying with a fallback credit token?**

*After a refusal I like to reword the prompt a bit, drop a couple of tools, and strip the thinking blocks before I send it to the backup Claude model. Will the token still be accepted?*

Those edits break the match that the token depends on. Fallback credit, in beta on the Messages API with the `fallback-credit-2026-07-01` header, discounts a retry of a refused request on another model, and that retry has to reproduce three things exactly as the refused request had them: the prompt, the tools, and the thinking blocks.

Keep the original request around and resend it to a permitted fallback model with `fallback_credit_token` added. By default, a token that fails yields a 400 error.